A platform architect at a logistics company is deciding how to run AI agents in the cloud for several teams. He wants a quick inventory of what Anthropic added for that purpose in May 2026.

At Code w/ Claude SF 2026, Anthropic introduced four new features for Claude Managed Agents on the Claude Platform, aimed at helping teams build and deploy cloud-hosted agents at scale. Dreaming is a scheduled process that reviews past sessions and curates memory. Multiagent orchestration lets a lead agent delegate to specialist subagents working in parallel. Outcomes has a separate grader check results against a rubric the developer defines. Webhooks notify the developer when an agent with a defined outcome is done. Anthropic's recap of May 12, 2026 said all four were available to all developers.